**Hook-written reasons in Claude Code's PreModelSwitch block message**

Claude Code's "blocked by a PreModelSwitch hook" message ends with a reason after the colon, and that reason is sometimes text the hook itself wrote. A PreModelSwitch hook, which rules on requested model switches, supplies such a reason when it denies the switch or asks for confirmation. One example is "Opus 4.6 is retired for this project. Use a newer model." The session remains on its current model. Address what the reason asks for, or pick a model your hooks allow.